**The shared `.git` directory in Claude Code worktrees**

The `.git` directory of the main repository is where git commands write when Claude Code runs them inside a worktree, a separate working directory with its own files and branch. This matters when the sandbox is enabled. In a session at the worktree's root, commands such as `git commit` work, and the root is where `claude --worktree` starts a session. If you run `claude` in a subdirectory of the worktree, those commands by default fail with an `index.lock` error.